# Planning memo: moving a pre-0.13.0 Kubernetes install of self-hosted Claude Managed Agents to 0.20.0

**Situation.** Our self-hosted Claude Managed Agents deployment runs a release older than 0.13.0 on Kubernetes. Argo CD manages it, and it has two environments, each with a sandbox values file. We can go straight to 0.20.0 without installing intermediate releases. This memo records four items from the larger plan.

**Extra reading for our release.** Because we are below 0.13.0, the changes for later releases aren't enough. We also need the 0.13.0 archive so that we can follow its `CHANGELOG.md`.

**Egress mode must be explicit.** For anyone coming from 0.14.0 or earlier, `helm upgrade` requires `egress.mode`, and both of our sandbox values files need it. We want outbound access to follow the old default, so we will choose `publicInternet` and supply `egress.clusterCIDRs` and `egress.cmaServer`. A deployment with `egress.mode: gateway` has a different requirement from 0.15.0 or earlier: it names the server's Services in the sandbox values file, or `helm upgrade` fails.

**Argo CD.** Automated sync goes off at the start of the maintenance window, since it could undo our edits or bring back components that we just stopped. Two conditions must hold before it goes on again: everything is running, and Argo CD's source matches what we deployed.

**Shutdown order.** The window opens with stopping running work. The server stays up until the sandboxes in both environments have stopped, which keeps them from losing memory store files that are still unsaved.